The owner of a meal-planning service set `claude-opus-4-7` in her Claude API requests and assumed that improvements would arrive by themselves. After hearing about newer releases, she asks why her service still runs Claude Opus 4.7.

Claude model IDs are built to stay put. Anthropic does not update the weights or configuration of an existing model ID, and an updated version ships under a new ID. Her requests go to the same Claude Opus 4.7 snapshot for the lifetime of that ID.

Upgrading is therefore an edit that she makes herself. To move to Claude Opus 4.8, she replaces the ID in her requests:

```text
claude-opus-4-7   (before)
claude-opus-4-8   (after)
```

The absence of a date in these IDs changes nothing here. From the 4.6 generation onward, a dateless ID is a fixed snapshot.